**Can flagged code still be written or committed?**

Yes: a write or commit goes through even when a security finding is raised against it in a Claude Code session. The finding is passed as an instruction to the Claude instance doing the writing, which deals with it in the conversation. Some issues may never be flagged, because the reviewing model is fallible. That is how every layer of the security-guidance plugin works, from the per-edit pattern check to the end-of-turn and commit reviews. The plugin serves as a single layer within defense in depth and does not cover security completely.